**A setup step that invoiced organizations can't skip**

Organizations that Anthropic invoices for API usage are spared several publishing requirements for Linked billing apps: no review, no proven domain, no homepage, and no redirect URI rule. It would be a mistake to conclude that nothing needs preparing. In Claude Platform OAuth, which is in beta, an app under invoiced billing can be published only after one piece of configuration is in place, and that piece is client authentication.